After a successful edit of a service account, the Claude API responds with status 200 and a JSON body describing the account. The example body carries an `id` such as `svac_01SDCCSbTxrXDpWc1phhtcfK`, a `type` of `"service_account"`, plus `name`, `description` and `organization_role`. It also includes `created_at` with `created_by_actor_id`, `updated_at` with `updated_by_actor_id`, and `archived_at` with `archived_by_actor_id`. This body is the `ServiceAccount` object that Update Service Account returns.